**`aqua-agents`: AQUA stage 5**

`aqua-agents` creates a project's subagents, and it is stage 5 of the AQUA workflow in the Aqua plugin for Claude. It designs a small team of agents. For each agent, the design sets one job, the skills that the agent uses and the tools that it may touch. The component then writes the agents to this location:

```
.claude/agents
```